**Symlinks and passwords in a plugin package**

A build step that preserves symbolic links, adds encryption, or picks a compression method other than DEFLATE or STORE yields a package that will be refused. So will one that contains a file ending in `.zip`, although `.mcpb` and `.dxt` packaged MCP servers may be included. The package goes up as individual files or as one ZIP archive named `.zip` or `.plugin`, optionally with a single wrapping folder. These are the upload form requirements for creating a plugin or version in the Plugins API for Claude Enterprise.